# Reference Passage: Where Context Management Data Lives in Three Response Types

Context editing, the beta Claude API feature that clears old thinking blocks or tool results on the server, returns information under the key `context_management`. Code that parses it meets three shapes.

**A complete message.** The key appears at the top level next to `content` and `usage`. Its `applied_edits` array lists the edits that the API applied to the request, one object each, distinguished by `type`:

```json
"context_management": {
  "applied_edits": [
    {
      "type": "clear_thinking_20251015",
      "cleared_thinking_turns": 3,
      "cleared_input_tokens": 15000
    },
    {
      "type": "clear_tool_uses_20250919",
      "cleared_tool_uses": 8,
      "cleared_input_tokens": 50000
    }
  ]
}
```

A parser can read `cleared_input_tokens` from either object, but it must branch on `type` for the content counter. Thinking block clearing counts `cleared_thinking_turns`, and tool result clearing counts `cleared_tool_uses`. Above, 3 thinking turns accounted for 15,000 tokens and 8 tool uses for 50,000.

**A streamed message.** The same array arrives near the end of the stream, in the final `message_delta` event. That event carries `delta` (holding `stop_reason` and `stop_sequence`), `usage`, and `context_management.applied_edits` side by side.

**A token count.** The token counting endpoint uses the key for a different value:

```json
{
  "input_tokens": 25000,
  "context_management": {
    "original_input_tokens": 70000
  }
}
```

Here the nested `original_input_tokens` is the prompt's size before anything was cleared. The outer `input_tokens` already reflects the edits, so treating it as the unedited size understates the conversation's real length.

All three shapes belong to requests sent with the beta header `context-management-2025-06-27` and a `context_management` parameter.